**Decision guide: does the Thuztra plugin fit your Claude Code setup?**

The Claude marketplace on claude.com carries a plugin called Thuztra. Three questions, each based on what its listing states, help to settle whether it suits a given setup.

*Do you have the Thuztra desktop app, or can you get it?* This comes first because the plugin is a skill only: it teaches Claude Code how to work with the app, and the workflow depends on that app being present. The listing gives Mac, Windows and Linux as the app's platforms. A user who has the plugin and lacks the app is missing a required piece.

*Are your strategies written in Python?* According to the listing, the plugin teaches Claude Code to backtest Python strategies through Thuztra. Backtesting means running a strategy over historical data to see how it would have done. Python is the only language that the listing names.

*Do you want checks around the backtest as well as the backtest itself?* The listing describes three. Claude Code is taught to check data, and to scan for look-ahead, the usual term for a test using information that was not yet available at the simulated time. It is also taught to read Thuztra's curve-fit verdict honestly. Curve-fitting commonly describes a strategy tuned so tightly to past data that its results reflect that data alone, and the verdict comes from the Thuztra app.

Someone who runs the app on one of the three platforms, writes strategies in Python and wants those checks matches the use that the listing describes.